**Decision Guide: Choosing a Tone for Outreach with Common Room**

The Common Room plugin, a partner-built entry in Anthropic's knowledge-work-plugins GitHub repository, has a compose-outreach skill whose formats guide matches tone to the sender's context with the recipient. Five contexts are listed, each with a tone and an approach. Find the one that describes your contact.

**The person came inbound, is on a trial, or is an active community member.** Write in a warm, helpful, collaborative voice. Start from what they have been doing and offer help.

**You have no prior relationship.** This is cold outreach. Stay professional, respectful and brief. Put the signal first, meaning the specific thing you observed that prompted the message, and be direct about why you are getting in touch now.

**The contact went dark.** This is re-engagement, and it calls for a casual, low-pressure tone. Keep the message short, acknowledge the gap, and make the ask easy.

**The recipient is an executive.** Be formal, concise and outcome-focused. Business impact leads the message, and the product does not.

**Your champion has taken a new job.** Be warm and congratulatory. Celebrate them before anything else, then gently explore the new opportunity.

What comes first differs across the contexts:

| Context | What the message leads with |
|---|---|
| Inbound, trial or active community member | Their activity |
| Cold outreach | The signal |
| Executive | Business impact |
| Champion job change | Celebration of the person |

For re-engagement the guide names no lead item of this kind. Its approach there is summarized as "Short, acknowledge the gap, easy ask".